**A shared request builder that trips up redemption**

Imagine a helper that adds the same options to every Claude API call, including retries after a refusal. One such option makes a retry with a fallback credit token (beta `fallback-credit-2026-07-01`) fail outright, and taking it off that retry resolves the failure. The option is `fallbacks`, and the error it causes reads ``fallback_credit_token: cannot be combined with `fallbacks` ``.